**What to cite when publishing results from an nf-core pipeline**

A researcher who publishes results from an nf-core run should cite the pipeline that produced them, such as rnaseq, sarek or atacseq. The citations to use are available in the CITATIONS.md file of the matching nf-core repository. This attribution guidance is given by the nextflow-development skill, which runs those three pipelines and belongs to the bio-research plugin in Anthropic's knowledge-work-plugins repository.